`session.status_terminated` and `session.status_idle` are the two event types that can end a basic Python loop for async tools in Claude Managed Agents (beta). A terminated session always ends the loop. An idle session ends it only if the stop reason is something other than `requires_action`:

```python
case "session.status_idle":
    if event.stop_reason.type != "requires_action":
        print(f"Session idle: {event.stop_reason.type}")
        break
case "session.status_terminated":
    break
```

Output that ends with `Session idle: end_turn` shows a finished turn. The rule is a simple one that assumes a single tool call, no budget, and no other call waiting on the client.